A middle school principal asks how three groups can start a lesson in different places without the lowest group ending on easier work. Rule R3 in the science reference of Anthropic's `k12-lesson-differentiation` skill answers with the Observation → Representation → Explanation progression. Below-level scaffolds route students up to grade-level explanation, not around it, and are not "just simpler tasks."

Each tier has its own entry point. The Below tier starts at Observation → Representation, structured and with supports, then moves into Explanation with a scaffolded CER frame. (A CER is an explanation in which students make a claim, cite evidence and say why it supports the claim.) The At tier enters at Representation → Explanation and writes a standard CER. The Above tier goes from Explanation → Extension, through generalization, a counter-phenomenon, quantification or an engineering application.